# Decision guide: keep or remove Auto mode on a Claude Desktop LLM gateway

Auto mode depends on a safety check that reviews what Claude does and blocks actions it judges risky. In a Claude Desktop deployment on an LLM gateway, the model provider behind the gateway performs that review by default and returns a *verdict*, its decision, for each action. Claude Code's built-in safety check is available only until February 16, 2027, and from then on Auto mode relies on the provider. The question for an administrator is whether verdicts reach the users' sessions.

**Verdicts arrive: keep Auto mode.** Sessions that receive the provider's verdicts work the same way after the built-in check ends.

**An action gets no verdict.** After the end date, an action that needs a review and goes without one either waits for a user to approve it or doesn't run.

**The gateway or provider can't return verdicts in time: remove Auto mode.** Turn off **Allow Auto mode** (`autoModeEnabled`). Auto mode then disappears from both tabs of Claude Desktop. Should turns in the Claude tab keep failing in **Manual** mode afterward, turn off **Server-side Auto mode checks** as well. Neither change reaches a user until that user quits and reopens Claude Desktop.

**You want Auto mode without the provider's review.** Switching off **Server-side Auto mode checks** (`inferenceGatewayAutoModeServerChecks`) isn't a lasting way to get this. Sessions request the provider's review while the setting is on, which is also its state when the key is unset. Once the built-in check has ended for all organizations, Claude Desktop 19.9903.1 or later requests the review even when the setting is off.